A bakery owner has five documents she wants checked for deadlines: two shop leases, two insurance policies and a purchase agreement. Her budget is tight, so she wants the cost worked out before trying anything.

Revalidata Contracts, a contract deadline reader in the Claude plugin marketplace, charges by the contract. Its listing states: "The first 3 contracts are free, then $0.50 each." For her five documents, three cost nothing and the other two cost $0.50 apiece, a total of $1.00. Someone with ten contracts would pay for seven of them, or $3.50.

The free allowance lets her see results on three real documents before paying. The listing warns that Revalidata can miss dates, and says how often is published at https://revalidata.com/accuracy.